**Grafana's `/api/` routes and their legacy status**

The `/api/` prefix is where most Grafana HTTP API paths live, according to the grafana-api skill reference in Anthropic's claude-tag-plugins repository, which adds that the paths aren't consistently versioned. Starting with Grafana 13, these routes are flagged as legacy in favor of Kubernetes-style resource APIs under this pattern:

```
/apis/<group>.grafana.app/...
```

The reference says that the legacy routes are not being disabled and remain fully operative on current Grafana Cloud and self-hosted instances.